Setting up accounts for a new database administrator, an IT coordinator named Sofia is tempted to grant broad access across the company's systems so that she won't get follow-up requests later.

The Zero Trust principle of "least privilege" points the other way. Anthropic's guide on Zero Trust for AI agents defines it as granting only the minimum access necessary for a specific task, and its example matches Sofia's case: a database administrator doesn't need access to the email server.

The reason is containment. By constraining what each identity can access, organizations contain the blast radius of any single compromise, meaning how far the damage from it can reach. Sofia gives the new hire the access that the database work requires and leaves the email server off the account.